**Q: What's the smallest Python server I could put behind a Helm-deployed MCP tunnel as a smoke test?**

Use the `hello-mcp` sample for MCP tunnels (research preview on Claude Platform). It is a Kubernetes Deployment and Service, both named `hello-mcp` in namespace `mcp-tunnel`, running this Python script on port 9000:

```python
from mcp.server import MCPServer

mcp = MCPServer("hello-server")


@mcp.tool()
def hello(name: str = "world") -> str:
    """Say hello to someone."""
    return f"Hello, {name}!"


if __name__ == "__main__":
    mcp.run(transport="streamable-http", host="0.0.0.0", port=9000, stateless_http=True)
```

The container uses `python:3.13-slim`, installs `mcp` with pip, and mounts the script from a ConfigMap called `hello-mcp-src`. Then point the Anthropic Helm chart at the Service in `values.yaml`:

```yaml
gateway:
  config:
    routes:
      echo: http://hello-mcp:9000
```

Claude reaches the sample at `echo.<your-tunnel-domain>`.